A user's approval of a managed MCP tool could carry over from one SSH Code session to later sessions on that host after Claude Desktop v20.10192.0 (2026-12-29) in third-party (3P) deployments. This concerned the "Always allow" choice for tools that came from `managedMcpServers`. To keep the approval from lasting that way, the administrator gave `mcpPersistentAlwaysAllowEnabled` the value `false`.